The HubSpot integration for Claude covers marketing analysis as well as customer records. Its listing in the Claude marketplace says that it can analyze campaign performance, and it names three kinds of content across which that analysis runs: emails, landing pages and blog posts. The same listing names campaign attribution among the tasks for which the integration is useful.